# Self-test: limits and traces of the Claude Admin API key exception

Background: in a Claude Console organization, the setting **Allow API keys to perform sensitive actions** lets API keys send Admin API requests that otherwise need an access token. Answer each question before reading on.

**1. The setting is on. Can a Console Admin API key send `POST /v1/organizations/providers/google/projects/{project_number}/data_controls`?**

No. This request sets the encryption keys or buckets for Claude Models on Google Cloud (Google managed), and no setting opens the `data_controls` requests to that key type. Send an access token. When the tool takes only API keys, use a personal key or service account key scoped to the organization, with the exception on.

**2. Which scope does a token need for the per-profile version, `POST /v1/user_profiles/{user_profile_id}/providers/google/data_controls`?**

It needs `user:developer` or `workspace:developer` instead of `org:admin`.

**3. Besides `data_controls`, what else remains off limits to a Console Admin API key?**

Two more groups do. One is setting External Storage or human review on a workspace. The other is adding, changing or deleting an OpenTelemetry destination, or changing which workspaces it covers.

**4. Why is this key type singled out?**

It isn't tied to any user or service account.

**5. You need to know whether the setting was changed. Where is the record?**

The Compliance API's Activity Feed holds it. Look at `claude_organization_settings_updated` entries and pick out those with an `api_key_sensitive_actions_enabled` update.